An analyst at an insurance firm starts a long simulation through an app that uses the Model Context Protocol (MCP). The progress updates go quiet. The app's developer can confirm that the connection is healthy, but neither of them knows whether the job is still running.

MCP proposal SEP-1686 (Tasks, created 2025-10-20) described this gap. Transport-level retries can show that a connection is alive, but they cannot answer whether one specific request is still executing. Once progress notifications stop, a client has no way to tell a server doing expensive work from a request that was lost.

Tasks close the gap on servers that support them. The developer sends the request as a task and polls `tasks/get` for its status by task ID. SEP-1686 is a historical record of the experimental `2025-11-25` feature, so the current specification governs implementation details.